**Q: Minimum backend work for a Claude for commerce pilot? Our cart and order services won't be available to my team until next quarter.**

Search and product details. The shopping agent in Claude for commerce, an open-source blueprint, reaches your systems through one backend interface that spans catalog, cart, preferences, order, policy, and fulfillment services. A pilot doesn't have to implement all of it. Build search and product details for real, and stub the rest, which in your case includes the cart and order methods.

Separately, the blueprint has configuration flags for systems that a business doesn't have, and switching a system off removes its tools and prompt lines from the agent. When your cart service is ready, the repository's backend guide covers checkout hand-off.